A courier dispatch bot on Claude Opus 5.5 receives tool calls containing postcodes that its routing engine wants without spaces. The developer rewrites the postcode in place, and the altered object ends up in the history sent back to the Claude API.

That breaks preserved thinking, the check that the conversation before a replayed thinking block is unchanged. A normalized or re-encoded `tool_use.input` is diagnosed as `tool_use_rewritten`, kind `blocks_modified`. The cleaned version belongs to the routing engine alone; Claude must get back precisely the input it sent. In Python, copy first:

```python
import copy

args = copy.deepcopy(block["input"])  # block is the tool_use block
args["postcode"] = args["postcode"].replace(" ", "")
result = plan_route(args)
# block["input"] is untouched and is replayed as received
```

The same rule applies to any other fix-up the engine needs.